While reading a spending report, the founder of a software consultancy notices a vendor bill waiting in Ramp and asks whether it can be approved right there, as part of the report.

Under the report-builder skill in Anthropic's Small Business plugin, it cannot. The skill uses Ramp read-only. Ramp's write actions, approving or rejecting a bill and marking a bill ready to sync, belong to a different skill, `ap-processor`, and never to a report.

The report can still read a good deal from Ramp. According to the skill, besides card spend Ramp carries real business and treasury account balances with history, vendor bill detail, and natural-language spend analytics. The founder can see that bill's detail and the account balances in the report, while the approval itself is work for `ap-processor`.